**Default values of `output_config.effort`, model by model**

`output_config.effort` controls thinking depth in a Claude Messages API request. Unset, it is `medium` on Claude Opus 5.6, Claude Sonnet 5.6 and Claude Opus 5.5, and `high` on Claude Opus 5. For the three `medium`-default models, where thinking is always on, effort is the way to set depth, because a thinking budget returns a 400. This fragment overrides their default:

```json
"output_config": {"effort": "high"}
```